While reviewing a teammate's drafts, support lead Ingrid clicks "see this article" on a page about exports, and the second page sends her right back to the first. She wonders whether to remove the return link.

This pattern is a circular link, and the `/kb-article` skill in the customer-support plugin of Anthropic's knowledge-work-plugins repository says to avoid it in a knowledge base. The rule reads: "if A links to B, B shouldn't link back to A unless both are genuinely useful entry points."

Ingrid's decision depends on that exception. If customers could reasonably start at either page and gain something by visiting the other, both links can stay. If the second page is only a follow-on to the first, she should delete the link that points back and leave the connection running one way.